**Signing in to the Claude Office add-in through your company's cloud**

When an organization serves Claude through an LLM gateway, Google Cloud Vertex AI, Amazon Bedrock, or Microsoft Foundry, its staff can use the Claude add-in in Excel, PowerPoint, Word, or Outlook without individual Claude accounts. The IT team knows which connection the organization uses, so ask them if you're unsure. After launching the add-in, you pick your connection from Gateway, Vertex, Bedrock, and Azure. That list appears once you select "Cloud provider or gateway" on the sign-in screen of Claude for Microsoft 365.